# On-call log: a Helm rollout of the MCP tunnel that stalled

*Claude Enterprise MCP tunnel, Kubernetes, default install name `mcp-tunnel`.*

**14:02** Edited `values.yaml`. The edit drops one route and leaves the egress policy and every other `networkPolicy` value alone. I confirmed that before running anything. Those values reach the running pods the moment they are applied, and a bad egress rule would sever the pods' connections before a rollout check could warn me, so they need review ahead of time.

**14:06** Ran the upgrade with the whole file and with the chart version and digest we recorded. I left out `--reuse-values`, because with that flag Helm can hold on to the route I just removed.

```bash
helm upgrade mcp-tunnel \
  oci://us-docker.pkg.dev/anthropic-public-registry/charts/tunnel:<chart-version>@<chart-digest> \
  -n mcp-tunnel \
  -f values.yaml &&
  kubectl -n mcp-tunnel rollout status deployment/mcp-tunnel &&
  kubectl -n mcp-tunnel get pods -l app.kubernetes.io/component=gateway
```

**14:11** The new pods are not Ready. For this tunnel, Ready means that a pod is connected to Anthropic, so these pods have not connected. Some old pods are still up.

**14:12** A teammate suggested leaving it until morning, since the old pods are serving. I declined: they serve only until they restart, so the cause of the stall has to be corrected now.

**14:30** Cause found and corrected. Ran the rollout status check and then the pod listing again. The listing shows no old pod, and each new pod is Ready, which together mark the change as complete.

**14:33** Made a tool call through the tunnel as the final test. It worked.